**Choosing an Ory Agent Plugin skill for application work**

The Ory Agent Plugin, which appears in the Claude plugin marketplace, is Ory's Claude Code plugin. It supplies scaffolding skills, a local Ory instance, and authentication, authorization and audit for every tool call. Four of its skills concern applications and integrations, and the questions below help pick among them.

**Does the application need login, registration, account recovery or email verification?** Use ory-auth-setup. It sets up a complete authentication system on Ory Network, with Ory Elements serving as the UI layer.

**Should the authentication application be built and tested without an Ory Network project?** Use ory-local-dev. It runs an Ory stack locally, made up of Kratos for identity, Keto for permissions, Hydra for OAuth2, and a gateway on port 4000.

**Is the goal an Ory Network integration inside the user's own application?** Use ory-build-integration. This skill wires the integration into that application by following the ory/integrates template patterns. An Action webhook handler is one example of such an integration.

**Is the goal to give an integration back to Ory?** Use ory-contribute-integration. It authors a new Ory Network integration as a contribution to ory/integrates, the public repository.

The last two skills both involve ory/integrates, so the deciding point is where the integration ends up. With ory-build-integration it goes into the user's app, and with ory-contribute-integration it is written for Ory's public repository.